Priya is building a Claude Code mod for her game studio. She wants a side pane that shows the sprite a teammate is currently editing, and her first attempt spells the picture out in colored block characters, which loses most of the detail.

A mod draws its interface from elements, and the element meant for real pictures is `Image`. It draws a PNG or raw pixels, and it does so in the terminal and in the Claude Code Desktop app. Priya can pass the sprite as base64 in `source.png`, or as raw pixels in `source.rgba`.

The picture appears only in some terminals: kitty 0.28 or later, Ghostty, and iTerm2 3.5 or later, where Claude Code v2.1.305 or later is also required. Other terminals show the element's `alt` text dimmed, so she should give the sprite a clear description. The mod type declarations list the props `Image` takes.